An application that runs the same Claude Managed Agents (beta) agent many times needs one new object per run: a session, created with `POST /v1/sessions`. A session has to point at a pre-created agent, the saved configuration it runs with. That agent comes from a single earlier call to `POST /v1/agents`, whose returned ID the application keeps. The two frequencies give the required pattern its shape: Agent once, Session every run.